**Why a call that was waiting for your answer got closed**

A call can be closed before you answer it in Claude Managed Agents (beta) with async tools. One cause is that the server ended the script that made the call, which closes all of that script's open calls. Triggers include your interrupt, the agent's own decision to end the script, a script that can't be resumed, and open scripts on the thread exceeding their shared memory limit. Others are a budget cap rule, an error that ends scripts, or a workflow run's thread failing at a non-budget stop. These are examples rather than a complete list.